**Making an MCP server manageable from an IdP admin console**

Enterprise administrators can configure access policies for a Model Context Protocol (MCP) server in their identity provider's (IdP) admin console when the server publishes its resource descriptor. This integration with IdP admin APIs is optional. The other step, which is not marked optional, is running the server with an authorization server that accepts Identity Assertion JWT Authorization Grants (ID-JAGs) issued by the IdP. These two steps describe how an MCP server supports the Enterprise-Managed Authorization extension.